A generalist analyst covers a cloud software vendor on Monday, a store chain on Tuesday and a regional bank on Wednesday, and the same standard columns do not describe all three well.

The `/comps` command in Anthropic's anthropics/financial-services repository lists additional metrics by industry for its comparable company analysis. For Software/SaaS, it adds ARR (annual recurring revenue), Net Dollar Retention and Rule of 40. For Retail, it adds same-store sales and inventory turns. For Financials, it adds ROE (return on equity), ROA (return on assets) and Efficiency Ratio.

These supplement the core operating and valuation metrics, such as Revenue and P/E. Her bank comparison therefore gains ROE, ROA and Efficiency Ratio, while her retailer comparison gains same-store sales and inventory turns.